**When Python code could first call Messages**

Calling the Messages endpoint from Anthropic's Python library, with helpers for handling streamed responses, dates back to 2023-12-19. Both the endpoint and its streaming helpers arrived together in anthropic-sdk-python 0.8.0. Image inputs for messages were not part of that release of the Anthropic Python SDK, and they followed in version 0.17.0 on 2024-03-04.